**Confirming in the logs that a request used single sign-on**

To see whether a call to a self-hosted Claude Managed Agents server was authenticated by an identity provider token, look in the server log for `auth=oidc`. Alongside it appear the issuer's configured `name` and `sub=`, which gives the caller's subject. The server logs these for every token-authenticated request. Callers present the token on any route where the shared server API key is accepted, in this header:

```
Authorization: Bearer <token>
```